A podcast-production tool is trialing an agent that keeps episode notes. The team wants notes refreshed faster than usual, and removals reported without being carried out.

Both are options on `EnvironmentWorker`, the SDK class that syncs memory stores in Claude Managed Agents self-hosted sandboxes (beta). A 10 s interval is shorter than the 15 s default and above the 5 s minimum. The log-only mode logs would-be deletes from the store.

Python, in seconds:

```python
EnvironmentWorker(client, environment_id=..., environment_key=..., workdir="/workspace", memory_sync_interval=10, memory_sync_deletions="log_only")
```

TypeScript, in milliseconds:

```typescript
new EnvironmentWorker({ client, environmentId, environmentKey, workdir: "/workspace", memorySyncIntervalMs: 10_000, memorySyncDeletions: "log_only" })
```

Go, as fields of `environments.EnvironmentWorkerOptions`:

```go
MemorySyncInterval: 10 * time.Second, MemorySyncDeletions: environments.MemorySyncDeletionsLogOnly
```

The shorter interval means more memory-store requests. Uploads and downloads of episode notes are unaffected by the deletion setting.